**Worked Example: Moving Work Between Jira and Confluence from Claude**

A project lead has added the Atlassian connector from the Claude marketplace (claude.com/marketplace/plugins/atlassian-connector), which lets people search, read and update Jira, Confluence, Bitbucket, Loom and other Atlassian apps from Claude. She wants to find some Jira issues, update one, and write up the result in Confluence.

1. **Finding and reading issues.** The connector's Jira tools include `searchJiraIssuesUsingJql` and `getJiraIssue`.
2. **Changing an issue.** For updates, the list offers `editJiraIssue`, `transitionJiraIssue` and `addOrEditJiraIssueComment`. If a follow-up issue is needed, `createJiraIssue` completes the set of six Jira tools.
3. **Writing it up.** On the Confluence side, `searchConfluence` and `getConfluenceContent` serve for finding and reading existing material, while `createConfluenceContent` and `updateConfluenceContent` serve for new and revised content.
4. **Removing a duplicate.** Suppose she also wants a duplicate issue deleted. Jira delete tools, like Jira project-administration tools, are off unless her organization admin has enabled them.

Three conditions hold across all four steps. The connector is Atlassian's Rovo MCP Server, and every action it takes runs with her own existing Atlassian permissions. Her admin's Rovo MCP server settings control which read, write and delete operations are available, so the write steps depend on those settings too. Finally, each tool call in the sequence, from the first search to the Confluence update, is recorded in her organization's audit log.